**How do I get the next page of chats from the Compliance API? The `last_id` value looks encoded, so I was going to decode it and build my own cursors.**

Take `last_id` from the most recent response of `GET /v1/compliance/apps/chats` and send it, unchanged, as the `after_id` query parameter on the next request. With the value stored in `LAST_ID`:

```bash
curl "https://api.anthropic.com/v1/compliance/apps/chats?after_id=$LAST_ID" \
    -H 'anthropic-version: 2026-10-21' \
    -H "Authorization: Bearer $ANTHROPIC_COMPLIANCE_API_KEY"
```

Drop the decoding plan. Both cursors, `last_id` and `first_id`, are opaque strings that clients should not parse or interpret. Their format may change without notice, so code that depends on their contents can break.